Running promotion for an online tea shop is a one-person job for Dario. He writes the emails, plans the seasonal push, tries to keep everything sounding like the same brand, and reports to the owner on what worked. He asks whether Anthropic offers something shaped around that role.

It does: the marketing plugin in the anthropics/knowledge-work-plugins repository on GitHub. The plugin drafts content, plans campaigns, enforces brand voice, briefs on competitors and reports on performance across channels.

Its connectors, which wire Claude to external tools through MCP servers, are Slack, Canva, Figma, HubSpot, Amplitude, Notion, Ahrefs, SimilarWeb and Klaviyo. Dario uses Canva and Klaviyo, both of which are listed. He installs the plugin in Claude Cowork from claude.com/plugins, and he can add the shop's own terminology and processes to its skill files so that Claude has his company's context.